Tests for an aquarium-care chatbot pass on the developer's office machine but fail on a freshly added CI runner. The call to the Claude Messages API comes back as a 403 `permission_error` with this message:

```text
Your IP address isn't in this organization's allowed range.
```

The organization has IP allowlisting (beta) turned on, which accepts covered requests only from listed IP ranges, and the runner's public address is outside the list. An admin or owner can add that address or its range, and the change can take up to 15 minutes to apply.

The same wording appears in Claude Code. A user signed in with a Claude account who is blocked by a Claude Enterprise organization's IP allowlist gets a 403 API error with this message.